The Claude Tag guide for startups, published by Anthropic in November 2026, offers an example setup for its reporting and handoffs use case. The Slack channels are #sales-pipeline, #customer-handoffs, #standup-summary and #qbr-prep, where QBR stands for quarterly business review. The connectors are Notion, Google Drive, Gong, Salesforce and Gainsight. Three threads and routines are listed: an end-of-day status draft, a pre-QBR brief and a deal handoff.